**Checking whether existing tools are covered**

Noor runs business systems for a software company and has a list of the apps the support team lives in. She needs to know which ones Claude's support plugin can reach without extra searching.

Anthropic's Customer Support plugin includes MCP connections, its links to outside tools, in six categories:

- **Chat:** Slack, for internal discussions and customer channel context.
- **Support platform:** Intercom, for ticket history and customer conversations.
- **CRM:** HubSpot, for account details and contact information.
- **Knowledge base:** Guru and Notion, for internal documentation and runbooks.
- **Project tracker:** Atlassian, for bug reports and feature requests.
- **Email and cloud storage:** Microsoft 365, for customer correspondence.

Noor can tick her list against these. For an app that does not appear, the plugin's CONNECTORS.md file gives alternative tools in each category.